**The `server_timeout` stop reason (beta)**

`server_timeout` is a Claude Messages API `stop_reason` value meaning that the API ended the request at or before its server timeout. Only a request that enables Resumable Messages receives it. Resumable Messages is a beta feature that allows one turn to span several requests. Treat a response with this stop reason as truncated, because its `content` holds only the complete blocks.